**Old in-history rule vs. new in-history rule**

*Two `role: "system"` entries in `messages`, many turns apart. First says metric units, second says imperial. Claude Messages API, Claude Opus 5.6. Which holds?*

Imperial. These entries are mid-conversation system messages, and when two of them conflict, the one positioned later in `messages` takes precedence. Each applies from the point where it appears, so the metric rule governed the turns between the two entries and the imperial rule governs what follows the second one.

You can therefore leave the earlier entry where it is and append the replacement. The new message still has to sit in a legal position: immediately after a `user` turn (or an `assistant` turn ending in a server tool result), and either last in `messages` or directly before an `assistant` turn.